**Releasing, revising, or removing an app**

Whether a developer wants to release an app, revise it, or get rid of it, each option exists for apps that use the Linked billing feature of Claude Platform OAuth. The actions are called publishing, changing, and deleting the app. One caution applies to anyone deciding to publish: Anthropic offers Claude Platform OAuth as a Beta Service, so it might not suit production use. Nor are its behavior, parameters, and endpoints fixed, since any of them can change during the beta.